A whole Google Cloud project can come under zero data retention (ZDR). For that reason a company offering ZDR to customers who apply to Anthropic asks its account team how to send approved traffic, and leaves ZDR off the project used for customers without Anthropic's approval. The company also has to have Google Cloud projects linked, and removing a link isn't something it can do alone. These rules hold on Claude Models on Google Cloud (Google managed).